**One admin approval for three Google file types**

A Google Workspace admin whose users want Claude to edit documents, spreadsheets, and presentations live in the pane beside the chat does not need to grant approval per file type. Although Google Docs, Sheets, and Slides are separate connectors inside Claude, a single approval is enough on Google's side, because all three run through the Claude for Google Drive app.